A freelancer maintains a PHP site for a bakery and wants Claude to write the weekly specials blurb. His plan was to hand-roll HTTP requests, but he would prefer a library that he can pull in like his other dependencies.

The Anthropic PHP SDK is that library for the Claude API. It is installed with Composer under the package name `anthropic-ai/sdk`, and the same command brings in Guzzle at version 7 through the constraint `guzzlehttp/guzzle:^7`.

```bash
mkdir claude-quickstart && cd claude-quickstart
composer require "anthropic-ai/sdk" "guzzlehttp/guzzle:^7"
```

His script then loads the SDK through Composer's autoload file at the top:

```php
<?php
require 'vendor/autoload.php';

use Anthropic\Client;

$client = new Client();
```

Saved as `quickstart.php`, the script runs from the project directory with `php quickstart.php`.